**Telling each new job where to run**

The backend of a translation-review product handles a request whenever a customer uploads a document. Its developer has already defined an agent and a sandbox configuration, and her draft handler tries to resend the full network and library settings with every upload.

Claude Managed Agents, currently in beta under the header `managed-agents-2026-04-01`, only needs a reference. The saved sandbox configuration is called an environment, and a new session is tied to it through the environment's ID, passed as a string in `environment_id`. With the Python SDK, where `agent` and `environment` are the objects created earlier, the handler becomes:

```python
session = client.beta.sessions.create(
    agent=agent.id,
    environment_id=environment.id,
)
```

Because the value is a plain string, she can keep the ID in her application settings and reuse it for every upload. Each session still gets its own isolated sandbox.